Claude Console organizations could not manage Claude Tag's Slack settings through the new `/v1/organizations/claude_tag/` endpoints when Anthropic announced them on October 23, 2026. Access at that time was offered to Claude Enterprise, with the endpoints marked as beta. The product with this availability limit is the Claude Tag API.